Someone who starts tmux with `-CC` in iTerm2 will see dimmed `alt` text instead of a Claude Code mod's picture. The same happens if fullscreen rendering is off, which `/tui fullscreen` at the Claude Code prompt corrects. The variable `CLAUDE_CODE_ALT_SCREEN_FULL_REPAINT` has to be unset as well. All three conditions (no `-CC`, fullscreen rendering on, the variable unset) must hold for the mod's `Image` element to draw in tmux inside iTerm2 3.5 or later.